**What the 1-hour TTL covers in Claude prompt caching**

TTL (time to live) is how long a cached prompt prefix stays available. With Claude API prompt caching, the 1-hour TTL is one of two options for workloads whose pauses between calls exceed five minutes; the other is a keep-alive, which holds the cache warm across the pause. The longer TTL has a clear limit on its reach. Calls separated by several hours fall outside it, so choosing the 1-hour setting for such traffic does not help.